**Q: A colleague told me that an Owner can change a setting to get Claude Tag working in Slack for a Zero Data Retention organization. Which setting is it?**

There isn't one. Claude Tag isn't available to a Claude organization that has a restricted compliance configuration, such as Zero Data Retention (ZDR). The reason is that Claude Tag retains channel memory and session transcripts. No setting lifts the restriction for an organization under that configuration. If you're seeing the restriction unexpectedly, check that the organization involved is the one you intended to use. Questions about your organization's compliance configuration go to your account team.